**Render sites that work in all three Claude Code apps**

`Pane`, `AbovePrompt`, `AskUserQuestion`, `Spinner`, `UserMessage`, `AssistantMessage`, and the tool call sites (`ToolUse`, `ToolResult`, `ToolGroup`) work in the terminal, the Desktop app, and the VS Code extension. These are render sites, the places where a Claude Code mod's `ui.render` hook can draw. For any other site, the render sites table for mods lists where it is raised. A hook can read `e.surface` to see which app is drawing.